**Q: Our CI agent runs under a normal GitHub user called `acme-ci`. Can I stop Claude Approvals from treating it like a human reviewer?**

Yes. Claude Approvals calls that a machine user: an agent that works under a user account other than `claude`. It can count the way a person does unless you exclude it. In `.claude/approvals.yml`, take its login out of the rule's set of approvers with `"!"`, as in `[humans, "!acme-ci"]`.

Protected files, which are the files that control how pull requests get reviewed, need one more step, because a machine user can be the one person they require. Put the set in a rule whose `paths` name those files, and mark it `nested: inherit`:

```yaml
  - purpose: "Review files take a person other than acme-ci."
    paths: ["REVIEW.md", "**/CODEOWNERS"]
    nested: inherit
    verdict: { claude: comments, seats: [{ count: 1, from: [humans, "!acme-ci"] }] }
```